**Before we commit a Rust service to Claude: how mature is the SDK, and is it async?**

Anthropic's Rust SDK, the `anthropic` crate, is in beta. The call is awaited, and the starter program runs under `#[tokio::main]`, so you add tokio too:

```bash
cargo add anthropic
cargo add tokio --features macros,rt-multi-thread
```

```rust
use anthropic::{
    Client,
    types::messages::{MessageCreateParams, MessageParam, Model},
};

#[tokio::main]
async fn main() -> anthropic::Result<()> {
    let client = Client::from_env()?;
    let params = MessageCreateParams::builder()
        .model(Model::ClaudeOpus5_6)
        .max_tokens(1024)
        .messages([MessageParam::user("Hello, Claude")])
        .build();
    let message = client.messages().create(params).await?;
    println!("{}", message.text());
    Ok(())
}
```

`Client::from_env()?` creates the client, and the builder assembles a Messages API request for Claude Opus 5.6 with a 1024-token limit and one user message. After `client.messages().create(params).await?` returns, `message.text()` gives you the reply to print.